**Q: I'm new to workers' comp. Is the pre-injury earnings figure really that important, or is it a minor input that gets sorted out quickly?**

It is central, and it is hard to get right. Bill Pieroni, DXC Technology's Global AI, Strategy & Growth Executive, called pre-injury average weekly earnings "the number the whole claim rides on." The figure averages 52 weeks of gross earnings and sets what an injured worker receives during recovery. In Anthropic's customer story about DXC's use of Claude, Pieroni explained: "It drives every weekly payment that follows. It's highly regulated and it's unforgiving." The story adds that projects tend to fall months behind getting the calculation right.